Haiku, the fastest model, is Anthropic's recommendation for building a hierarchical Claude ticket classifier, in which a top-level classifier hands tickets to sub-classifiers. The reason is the design's drawback: multiple classifiers can increase latency. Its benefit is that each parent path can have a different prompt, which allows more targeted, context-specific classification and can lead to better accuracy and more nuanced handling of customer requests. A Haiku model ID used for ticket routing is `claude-haiku-5-5`.